**Q: Some of my Claude eval cases produce SVG drawings. SVG is only a picture format, so can I paste the `<svg>` markup inline on my custom hillclimb page?**

Don't inline the markup. On a custom eval or hillclimb page (one you write in addition to the builder's `report.html`), SVG written by the model is displayed in exactly one way: as an `<img>`. Model output is data on such a page, and pasting it into the document would turn it into markup.

The page's Content Security Policy sets `img-src data:`, so supply the image as a `data:` URI. In a JavaScript build script running on `node`:

```js
const src = "data:image/svg+xml;base64," + Buffer.from(svg).toString("base64");
const tag = `<img src="${src}">`;
```